The `agents/` directory of the skill-creator skill, in Anthropic's claude-plugins-official GitHub repository, contains instructions for specialized subagents. It lists three files: `agents/grader.md`, `agents/comparator.md` and `agents/analyzer.md`. The skill-creator skill helps users create new skills, improve existing ones and measure their performance, and its SKILL.md tells Claude when to open these files: "Read them when you need to spawn the relevant subagent."